The per-token prices computed by a dog-walking marketplace's finance script wobble from run to run. The script asks for data from "a week ago" until "right now", in local time, and divides cost by tokens.

When deriving realized rates from the Usage and Cost Analytics API, the range has two rules. Both `starting_at` and `ending_at` should be UTC midnights. And `ending_at` must be at or before the earlier of the two `data_refreshed_at` values returned by `GET /v1/organizations/analytics/cost` and `GET /v1/organizations/analytics/usage`. If `/usage` was refreshed Thursday afternoon UTC and `/cost` Wednesday evening UTC, the Wednesday value governs, so the latest valid end is the UTC midnight that began Wednesday. The script should read both refresh values first, pick the end date from them, and use that same range for both reads.